**Q: After registering one of my customers as a user profile on the Claude API, do I attach something once, or on every call?**

On every call made for that customer. Creating a user profile for an end customer (a customer who uses Claude through your product or platform) gets you an ID assigned by Anthropic, and you send it with each Claude API request you make on that customer's behalf. The ID is opaque: none of the details you provided at creation are contained in it. Each end customer gets their own profile, so a request made for one customer carries that customer's ID, which lets Anthropic tell their traffic apart from everyone else's.